**From a lapsed certificate back to daily renewal**

An expired server certificate on a Claude Enterprise MCP tunnel takes several actions to repair, and running the renewal is only the second. Ahead of it, rerun setup when the previous setup run failed. After it, run setup if the renewal requests that, get the new certificate into use, and correct whatever stopped the daily renewal. Everything happens in the cluster or on the first Docker Compose host, and it applies to certificates issued by the setup component.